**Q: We already have a RainFocus login. That's all I need to start using the RainFocus connector in Claude, right?**

Not by itself. The RainFocus connector for Claude has further requirements beyond the account: that RainFocus account needs Integration Suite access, and there has to be a configured MCP Profile. MCP Profiles is the OAuth-secured layer within RainFocus Nexus that connects AI agents to event data, and it is configured through the Integration Suite. So before relying on the connector, confirm three things: that you have a RainFocus account, that it includes access to the Integration Suite, and that an MCP Profile has been set up.